`Got:`, `Needed one of:` and `Needed:` are the labels in the message of a scope-related 403 Forbidden (`permission_error`) from the Claude Compliance API. The error means the key in `x-api-key` is valid but has no scope that the endpoint accepts. `Got:` lists the key's scopes. `Needed one of:` appears on read endpoints, where any one listed scope is enough. `Needed:` appears on delete endpoints and names the required scope.

```text
Missing required scopes. Got: ['read:compliance_activities'] Needed one of: ['read:compliance_user_data', 'read:org_audit']
```